**Where to put a "mannered prose" instruction**

A "mannered prose" instruction defines an anti-pattern, writing that uses metaphor and flourish in place of direct statement, so that Claude Fable 5.1 can avoid it. The preferred location is a user message, and the system prompt also works. The instruction helps with writing density: in some cases Claude Fable 5.1 produces longer sentences and fewer paragraph breaks than Claude Fable 5. Density is the weakness being treated here, since Claude Fable 5.1's writing contains few stock phrases and little unexplained jargon.